By turn 50 of an extended chat with Claude, an application that never trims its history is sending all 50 exchanges on every API call. No tool results are involved. Questions, detailed responses and follow-ups add messages on their own, producing the same accumulation problem that tool-heavy agents face. The remedy described in the Claude Cookbook of November 24, 2025 is context compaction, meaning the history is swapped for a summary. Tool-free chat loops implement it by hand, because `compaction_control` in the Anthropic Python SDK belongs to `tool_runner`. With Opus 4.6, the cookbook suggests server-side compaction.